An office cleaning company owner has a long prospect list in which some contacts are marked "inferred." He would like to email everyone at once and be done. The outreach-composer skill in Anthropic's small-business plugin tells Claude never to send to a contact marked "inferred" without flagging it separately, so those entries are called out on their own before anything is sent to them.

The skill gives a specific reason. Bounces at volume damage the owner's sending domain, the domain his email comes from, for months. That damage does not stay with the prospecting campaign, because it reaches his real customer mail too. The separate flag applies alongside the skill's general rule that nothing is sent without an explicit yes for that specific batch.